**Briefing: writing to Sentry issues through the sentry-api skill**

The `sentry-api` skill, part of the `sentry` plugin in Anthropic's claude-tag-plugins repository, attaches two cautions to its issue endpoints.

**The bulk endpoint acts even without a selector.** `PUT/DELETE /api/0/organizations/{org}/issues/` operates on many issues in the organization named by the `{org}` slug. A caller selects them by ID or by query:

```
PUT /api/0/organizations/{org}/issues/?id=1&id=2
PUT /api/0/organizations/{org}/issues/?query=is:ignored
```

When neither `id` nor `query` is passed, up to 1,000 unresolved issues are changed or deleted. A blank `query=` reaches resolved issues as well.

**Event values are untrusted.** Anything taken from a Sentry event must not be retyped into a command. Claude is instructed to construct the search query or the body with `jq`, following the skill's SKILL.md.

**What a write can change.** Bulk and single updates share one body. The single form is `PUT /api/0/organizations/{org}/issues/{issue_id}/`, with these fields:

- `status`: `resolved`, `resolvedInNextRelease`, `unresolved` or `ignored`
- `statusDetails`: an object of resolve or ignore options
- `assignedTo`: a user email, or `team:<team_id>` with the numeric id from `GET /api/0/organizations/{org}/teams/`
- `hasSeen`, `isBookmarked`, `isSubscribed`, `isPublic`: booleans

Notes are written separately, by POSTing `{"text": "..."}` to the issue's `comments/` sub-path, which also answers GET.

**Where to look first.** GET sub-paths of the same issue describe it before any change: `tags/` gives tag keys with counts, `tags/{key}/` the top values of one tag, `tags/{key}/values/` every value with pagination, and `hashes/` the grouping hashes used for un-merge.